**Posting the downloaded file back returns an error**

Kwame, a DevOps contractor for a nonprofit, downloads the Claude Desktop configuration through the Admin API, edits one setting, and POSTs the same file back. The request fails with `400`. He then considers sending only the part that he changed.

Neither approach matches how the write works. A POST to `https://api.anthropic.com/v1/organizations/desktop_config` replaces the whole document and accepts only four fields. Three of them, `config`, `status`, and `group_settings`, must all be sent, including the parts that aren't changing. The fourth, `expected_version`, carries the `version` that was read and guards against overwriting someone else's change.

The downloaded file also contains `version`, `checksum`, and `updated_at`, and sending any of these returns `400`. This command builds a body without them:

```bash
jq -e 'select(.version != null) | {config, status, group_settings, expected_version: .version}' \
  desktop-config.json > update.json
```

Kwame edits `update.json` and sends that file.